The newer Claude tokenizer, the component that splits text into the tokens a model processes, is used by Claude 4.7 and later models and by Claude Mythos Preview (`claude-mythos-preview`). Given identical text, it produces approximately 30 percent more tokens than earlier Claude models do. A token estimate measured on an older model, such as Claude Sonnet 4.6, therefore tends to run low for models that use the newer tokenizer.